A video game studio uses Claude Platform on AWS for tools that only its staff touch: a dialogue drafting helper and a build-log summarizer. No outside customer's traffic is involved. The studio's tools engineer wants Anthropic's safeguards on this work and is about to open the portal linked from the Console's Grants or Programs page.

That portal, the Verification Portal, is the wrong route here. On Claude Platform on AWS and Claude Models on Google Cloud (Anthropic managed), admins use it to accept the terms when a company offers Enterprise Frontier Safeguards (EFS) to its customers. Using EFS for a team's own work in an internal organization is handled differently on these two platforms: the company contacts its Anthropic account team instead of using the portal.

So the engineer's next move is a message to the studio's account team, asking to use EFS in the internal organization.